**Run now and web fetch prompts**

Run now starts a run of a Cowork scheduled task yourself, and in that run Claude can ask you about fetching a link. Claude can also ask in any run after you reply in it. By contrast, it can't ask when the task starts on its schedule. This describes tasks on your computer in the latest version of Claude Desktop. Earlier versions and cloud tasks can differ, and not every account has the web fetch prompt.